**Q: When a skill kicks in, does Claude Code spin it off as its own separate worker? I thought that's what skills did, and now I can't tell them apart from subagents.**

Running separately is what subagents do, and skills work another way. When a skill activates in Claude Code, its instructions join the existing context, so it adds knowledge to the conversation you are already having.

A subagent runs in a separate context that is isolated from the main conversation. It receives a task, works on it independently, and returns the results. In short, a skill changes what Claude knows in the current conversation, while a subagent carries out delegated work outside it.